A developer building a plant-care chat app has given Claude a function that looks up a user's watering history. She started writing a keyword filter to decide which messages should reach that function and which should get a plain reply. The Claude API already makes that decision. The `tool_choice` parameter, which governs tool calling, defaults to `{"type": "auto"}`. Under that setting Claude Opus 5.6 determines on each turn whether to call a tool or respond directly. This Python SDK request leaves `tool_choice` out, so the default applies:

```python
import anthropic

client = anthropic.Anthropic()
response = client.messages.create(
    model="claude-opus-5-6",
    max_tokens=1024,
    tools=[{
        "name": "get_watering_history",
        "description": "Get past watering dates for a plant.",
        "input_schema": {
            "type": "object",
            "properties": {"plant": {"type": "string"}},
            "required": ["plant"],
        },
    }],
    messages=[{"role": "user", "content": "When did I last water my fern?"}],
)
```

When Claude chooses the function, the response has `stop_reason: "tool_use"` and a `tool_use` block for her code to run.